**Worked example: from a long recording to a captioned short clip with VideoDB**

Suppose that a user has connected the VideoDB connector for Claude and has shared a public link to a recorded product discussion. The goal is a short clip about pricing, with captions.

*Finding and joining the moments.* The user types a prompt suggested in the VideoDB marketplace listing: "Find where they discuss pricing in this video and combine those moments into one clip." The request draws on the connector's ability to search by what is said or shown, cut the matching segments, and combine them. The same ability produces highlight reels, montages and compilations, and it applies to searchable libraries as well as single videos.

*Adding text for the speech.* Another suggested prompt reads, "Transcribe this video and add in captions." The connector turns speech into timestamped text, can retrieve transcripts, and adds burned-in subtitles, meaning captions that are part of the picture itself.

*Editing.* The user can next ask to trim the footage, to add text, an image or an existing audio track, or to reframe the clip for Shorts and Reels.

*Delivery.* The result can be streamed, or the user can request an MP4 export.

Among the connector's listed tools, those for questions, clips, subtitles, thumbnails and downloads include `ask_video`, `ask_collection`, `generate_clip`, `compile_clips`, `create_highlight_clip`, `add_subtitles`, `generate_thumbnail`, `download_stream` and `download_timeline_render`.